Devon, an executive assistant, notices that the model menu in Claude for Outlook is shorter than the list of models his IT team says the company gateway offers. He asks whether someone has to retype model names into his settings.

His company's gateway uses `gateway_api_format: anthropic`, the default API format for the Claude Office add-ins (Claude for M365). In that format the add-in discovers available Claude models by calling the gateway's `GET /v1/models` endpoint, at sign-in and again each time the pane loads. The menu therefore comes from what the gateway lists.

Outlook narrows it further, offering only the listed models that it supports. Claude for Outlook needs Claude Opus 4.7 or later, or Claude Sonnet 5 or later, available on the connection path.